Aisha is writing an importer that loads exported dashboards and films into her team's archive. Her first draft uses a strict schema that throws an error on any field or line type it hasn't seen.

A strict schema is the wrong fit. Her input is `files/_data.jsonl`, found in the ZIP archive that the Compliance API's Download Code Artifact Content endpoint returns with `multi_file_format=zip` for a Claude Data dashboard (`claude_dashboards`) or a Claude Motion film (`claude_motion`). Each line is a JSON object with a `type`. A `record` line carries `collection`, `key` and `data`, while the closing `end` line carries `whole`.

The format of `collection`, `key` and `data` depends on the app and can change without notice. Aisha's importer should skip unknown types and fields instead of failing on them, and should not rely on those three values keeping today's shape.